Some automated runs at a garden-center price-comparison service seem to end in errors, and the developer has started tallying failures by hand. The runs use Claude Managed Agents on Claude Platform on AWS.

The Claude Console already shows this at three levels. **Agents overview** gives session counts, error rates, and active time for the agents in a workspace, which points to the agent that misbehaves. On the **Agents** page, that agent's **Observability** tab shows its session analytics. **Sessions** lists agent sessions with their event history, so he can read what happened in one failed run.

Access control differs among the three. **Sessions** goes through the AWS gateway, where IAM actions apply. **Agents overview**, apart from its list of agents, and the **Observability** tab send requests directly to Anthropic and bypass IAM action checks.